A gateway administrator at a logistics company wants Claude Desktop sessions to be able to search among their tools. He hesitates, because he does not want one switch to bring along other experimental features that his gateway team has not tested.

The setting is `toolSearchEnabled`. Claude Desktop v1.40609.0, released on 2026-08-27, changed how it behaves on gateway deployments: it enables tool search alone, and the other experimental Claude Code betas stay suppressed. With devices on v1.40609.0 or later, he can turn on `toolSearchEnabled` in the managed configuration and get only tool search. The reverse also holds: the key is not a way to unlock other experimental Claude Code betas on a gateway. The change was listed for third-party (3P) deployments and described for gateway deployments specifically.